**We run agents on both `claude-opus-5-6` and Claude Haiku 5.5. Can both handle a follow-up typed during tool execution the same way?**

No, the placement differs. The goal on both is for Claude to absorb the follow-up into the work in progress and not drop that work to treat the text as a brand-new request.

On `claude-opus-5-6`, relay the user's input as a mid-conversation system message, a `"role": "system"` entry in the Messages API `messages` array, positioned after the next tool result.

Claude Haiku 5.5 and Claude Sonnet 5.5 are the exceptions. On those two models, put the user's words in a `text` block within the `user` message that carries the tool results, after the last `tool_result` block.